Five slash commands come with one marketing plugin in the Claude marketplace: `/weekly-digest`, `/deal-pipeline-review`, `/campaign-report`, `/automation-audit` and `/audience-health`. Alongside them sit six components for automations, campaigns, contacts, deals, deliverability and reporting, named `automation-builder`, `campaign-strategist`, `contact-operations`, `deals-crm`, `deliverability-advisor` and `reporting-analyst`. Two more, `marketing-planner` and `data-operations`, complete the set. All of these belong to the ActiveCampaign plugin for Claude.